# LD_LIBRARY_PATH and RPATH compared for the Zoom Video SDK on Linux

A program built with the Zoom Video SDK on Linux has to locate the Qt5 libraries kept in `lib/zoom_video_sdk`. The Qt5 dependencies guide in the partner-built Zoom plugin, part of Anthropic's knowledge-work-plugins GitHub repository, shows two ways to point to that directory.

| | `LD_LIBRARY_PATH` | RPATH |
|---|---|---|
| What it is | An environment variable listing library directories | A library search path recorded in the built program |
| Where it is set | In the shell, with `export` | In CMakeLists.txt, with `set_target_properties` |
| Value in the guide | `/path/to/lib/zoom_video_sdk`, appended to the existing value | `"${CMAKE_SOURCE_DIR}/lib/zoom_video_sdk"` |

The shell approach keeps whatever the variable already holds and adds the SDK directory at the end:

```bash
export LD_LIBRARY_PATH=$LD_LIBRARY_PATH:/path/to/lib/zoom_video_sdk
```

With CMake, two properties receive an identical path:

```cmake
set_target_properties(${PROJECT_NAME} PROPERTIES
    BUILD_RPATH "${CMAKE_SOURCE_DIR}/lib/zoom_video_sdk"
    INSTALL_RPATH "${CMAKE_SOURCE_DIR}/lib/zoom_video_sdk"
)
```

The choice between them comes up directly with the error "libQt5Core.so.5: cannot open shared object file". For that error, the guide first has the developer run `echo $LD_LIBRARY_PATH` to check the path. It then offers either remedy: add the SDK library directory to the variable, or set the directory in the CMake RPATH. Of the two, the guide labels RPATH as recommended.